Jun coaches runners and wrote one page of instructions for how Claude should lay out weekly training plans. There are no scripts or templates, and building an archive for a single file feels like extra work.

That page can be a custom skill, instructions Claude loads when a task matches the skill's description. The upload in claude.ai and the Claude desktop app accepts a ZIP file, a `.skill` file, or a single `.md` file whose frontmatter has the `name` and `description` fields. Jun's file qualifies once it starts like this:

```markdown
---
name: training-plan
description: Lay out weekly training plans for runners, with one row per day.
---
```

Jun opens the skills page, selects **Add**, then **Upload skill** (or **Upload plugin** if that isn't shown), and adds the file. Team and Enterprise members also need skills turned on and organization settings that allow uploads.